**Design note: a release notes summarizer built on Claude's web fetch tool**

*Goal.* A service takes the URL of a public release notes page, has Claude read it with the web fetch tool and returns a summary. Web fetch retrieves full webpages and PDF documents.

*API choice.* The team runs on Claude Platform on AWS and may later add Microsoft Foundry. On AWS, as on the Claude API and Claude Models on Google Cloud (Anthropic managed), web fetch works for all models through either the Messages API or Managed Agents. Foundry lists only the Messages API for this tool, with all models covered on Azure-hosted and Anthropic-hosted deployments alike. The design uses the Messages API because it is common to all of these platforms.

*Version choice.* The service pins the basic version, since it is the only one that Azure-hosted Foundry deployments support:

```json
{"type": "web_fetch_20250910", "name": "web_fetch", "max_uses": 5}
```

This gives up dynamic filtering (Claude filtering fetched content with code), response inclusion and cache bypass, none of which Azure hosting provides.

*Data flow.* Requests go to `/v1/messages` with the `web_fetch` tool, which is the endpoint covered by the tool's data handling terms. Under those terms, web fetch is eligible for zero data retention, with restrictions for Covered Models, and is not eligible for HIPAA. The API response carries the fetched page content, so the service receives the retrieved material along with Claude's summary. On the other side of the fetch, the publisher of the release notes might retain the fetched URL and request metadata according to its own policies.